Zoom AI Services Scribe exposes six endpoints, according to the API reference in the partner-built Zoom plugin of Anthropic's knowledge-work-plugins repository. One of them transcribes synchronously:

```
POST /aiservices/scribe/transcribe
```

Its operation ID is `createFastAsr`. The other five handle batch jobs and live under `/aiservices/scribe/jobs`. They submit a job, list jobs, get a job's status, cancel a job and list the files that belong to a job.